Hana, a freelance developer, has spent an hour renaming folders and rerunning her script. Her client's add-on for a Claude Agent SDK agent isn't among the loaded ones, and she is guessing at causes one after another.

The SDK reports a reason. When a plugin, a local directory of skills, agents, hooks, or MCP servers, is missing from the `plugins` list in the init message, she should first read that message's `plugin_errors` field. The init message is the one with type `system` and subtype `init`.

With the reason in hand, she works through four checks. The `path` must point to the plugin root directory. The `plugin.json` manifest, if the plugin includes one, must have valid JSON syntax. The directory must be readable. It must also exist, since the SDK skips a nonexistent path and continues the session.